**Are vaults private even from administrators?** *I told my team that the MCP tokens in their vaults on our self-hosted Claude Managed Agents server are usable only by them. Now I'm doubting it.*

Your doubt is justified. Callers with the `developer` or `user` role can't see each other's vaults, but an `admin` sees and changes everything and can start a session that uses any user's vault. The server API key has that same administrator access.

Treat the role accordingly. Give `admin` only to groups that you trust with every user's MCP tokens, and map it to exact group names in the issuer entry rather than to patterns such as `"eng-*"`:

```yaml
roles:
  - group: cma-admins
    role: admin
```